**`helm uninstall` after a failed sandbox chart reinstall**

`helm uninstall` deletes the sandboxes' network policies, so don't run it when a reinstall of the self-hosted Claude Managed Agents sandbox chart fails on GKE. Fix the cause and repeat all the reinstall commands. If only `.spec.replicas` conflicts, add `--force-conflicts` to `helm install`, as shown here:

```bash
kubectl -n cma delete sandboxtemplates,sandboxwarmpools --all
kubectl -n cma delete secret -l owner=helm,name=cma
helm install cma kubernetes/chart --namespace cma -f cma-values.yaml --wait --force-conflicts
kubectl -n cma rollout restart deployment
```